A listener attached only to a child thread's stream in Claude Managed Agents never receives the session's usage snapshot, because those thread-level streams leave it out. A listener on the session stream does receive it, and so does code that pages through the session's events list. This matters when spending hits the budget cap: the session stream already delivers the final cost of that work, which saves a follow-up fetch. The snapshot arrives as an event of type `session.usage`.